**Condensing a trial in the Clinical Trial Forecast skill**

The Clinical Trial Forecast skill, kept in the anthropics/life-sciences GitHub repository, estimates the probability that a registered clinical trial meets its goal. One of its prompt files, `clinical-trial-forecast/prompts/trial_checklist_condense.md`, handles a narrow job: it tells Claude to take the item-level analysis of a single trial and condense it into that trial's analysis document and its trial card. The file is a template. Its placeholders are `{{report_kind}}` for the kind of report, `{{indication}}` for the indication, `{{goal}}` for the report goal, `{{nct}}` for the trial's NCT id and `{{group_titles}}` for the titles of the worker groups.

Two sets of inputs feed the step. The first is every file in the folder `analyses/{{nct}}/items/`, which holds one JSON file for each answered item. An item file records the question, a structured answer, an `answer_markdown` field, a confidence, the sources and the gaps. The second input is the registry summary at `trials/{{nct}}.json`, from which the prompt names two parts, the classification and the `index_row`.

These files also set the boundary of what may be written. The instruction reads: "Do not invent facts beyond those files; keep citations exactly as written there." A citation is therefore carried over from the item files or registry summary without being reworded.

Four outputs come back from the step. `analysis_markdown` is the longer analysis document, `card_markdown` is the short trial card, and `key_facts` and `gaps` are each returned as a list.